**`resolvedModel` on an `async_launched` Agent result**

In the Python Agent SDK, `resolvedModel` has a specific meaning on the `async_launched` variant of the built-in `Agent` tool's output, the variant for background tasks. There it names the model the agent was using at the moment it moved to the background. If the model was swapped before that transition, the field shows the model after the swap. Claude Code v2.1.212 or later is required for this behavior.

```python
def model_at_backgrounding(result: dict):
    if result["status"] == "async_launched":
        return result.get("resolvedModel")
```